Devon, a backend engineer, has a large shared board that maps his team's whole order system. He has a question about the payment retry steps in one corner, and he has begun typing a long description of which boxes he means so that Claude looks at the right ones.

Claude Whiteboards has a shorter way. To ask Claude about just one part of a whiteboard, you drag across that region of the board. Devon drags across the retry steps and asks his question about that part, with no need to list the boxes in words.

Claude Whiteboards is the shared board where Claude draws ideas with shapes, arrows, and sections. It is available in beta on Pro, Max, Ultra, Team, and Enterprise plans, on web, Claude Desktop, and Claude Mobile.